**During a 529 spike, our Java service gives up on Claude API calls sooner than I'd like. Can I make it try harder?**

Yes, raise the retry count on the client. Out of the box, the Claude API SDKs allow two retries after a failed request, so a call is attempted three times at most. In Java the setting is `.maxRetries()`. If you have services in other languages, the same option is spelled differently in each SDK:

- Python: `max_retries`
- TypeScript and PHP: `maxRetries`
- C#: `MaxRetries`
- Go: `option.WithMaxRetries()`
- Rust: `.max_retries()`

The number counts retries rather than total attempts. Setting it to `0` disables retrying, which leaves a single attempt per request.